Mounting certificate files into the pods by hand was the first idea of an engineer at a library management vendor, whose team issues the certificate for the proxy between claude.ai and a private lending server. The Helm chart has a value for this.

For an MCP tunnel in Claude Enterprise with the **Your own server certificate** option, once the certificate has passed its check, replace the `certificates` block in `values.yaml`:

```yaml
certificates:
  serverCertSecret: tunnel-tls
```

Then, in the directory that holds the certificate and its key, create the Secret that the value names:

```bash
kubectl -n mcp-tunnel create secret generic tunnel-tls \
  --from-file=tls.crt --from-file=tls.key
```

The namespace is `mcp-tunnel` unless you picked another install name. This option runs no setup component and no renewal job, so renewing the certificate before it expires falls to you.